A spreadsheet-analysis startup lets customers upload messy sales files for an agent to clean and chart. Its tools run on the startup's servers through one long-lived Python process, and leftover files from one job keep turning up in the next. The team wants a blank machine for every job.

The startup uses Claude Managed Agents with a self-hosted environment, where Anthropic runs the agent loop and tool execution happens on the developer's infrastructure. Its process calls `EnvironmentWorker.run()`, which polls for work and executes tools in the same process. Separate containers call for the mid-level work poller, placed in a thin orchestrator. The poller yields `work` items, and the orchestrator starts a fresh container for each one, skipping items where `work.data.type != "session"`. Each container's entrypoint runs `ant beta:worker run` or `EnvironmentWorker(...).handle_item()`, and the second is required when the session attaches memory stores.